A certificate authority (CA) with 60 days left before expiry is still inside its validity period, which is the baseline that every CA you bring to a Claude Enterprise MCP tunnel must meet. It would nonetheless fall short under one certificate option. With "Your own CA", the remaining validity has to exceed 90 days, so exactly 90 days isn't enough either.